Before a firm record is created or altered in Clio Manage, the legal AI agent Vincent asks first, and Claude relays the request to the user. Logging time, reviewing tasks and the calendar, locating notes and documents, and looking up a matter's deadlines, parties and status are all possible from Claude. The integration behind this is the Clio plugin.